**Troubleshooting long or unattended Claude Code sessions**

**Symptom: a high `CLAUDE_CODE_MAX_RETRIES` value seems to have no effect.**
Claude Code 2.1.186 (June 22, 2026) capped this variable at 15 and directed unattended sessions to `CLAUDE_CODE_RETRY_WATCHDOG` instead. Version 2.1.199 (July 2, 2026) extended the watchdog: it lifts the cap of 15 on `CLAUDE_CODE_MAX_RETRIES` and raises the default retry count for non-capacity transient errors to 300. Run `claude --version` to see which behavior applies.

**Symptom: an idle background shell command is gone.**
Version 2.1.193 (June 25, 2026) added automatic memory-pressure reaping for idle background shell commands. To rule it in or out, or to keep such commands alive, disable it:

```bash
export CLAUDE_CODE_DISABLE_BG_SHELL_PRESSURE_REAP=1
```

**Symptom: the sandbox asks about the same host on every connection.**
That was the behavior before 2.1.191 (June 24, 2026). The release changed the sandbox network permission dialog so that a host allowed with "Yes" is remembered for the rest of the session. The approval is described as lasting for the session, so plan on answering again in a new one.

**Symptom: an MCP (Model Context Protocol) server fails after a brief network drop.**
Check for a version older than 2.1.191. That release made capability discovery, meaning the `tools/list`, `prompts/list` and `resources/list` requests, retry transient network errors with short backoff. OAuth discovery and token requests gained a single retry.

**Symptom: no browser window opens for MCP OAuth.**
In a headless environment this is intended. Since 2.1.191, Claude Code skips the popup there and shows the paste-the-URL prompt directly.